**Q: If I run `/competitive-brief` in Anthropic's product-management plugin, what actually happens? Do I have to spell everything out up front?**

You can start with just the command. The README for the product-management plugin, in Anthropic's knowledge-work-plugins repository, gives an example in which Claude opens by asking which competitor(s) or feature area to analyze:

```
You: /competitive-brief
Claude: Which competitor(s) or feature area do you want to analyze?
You: Compare our onboarding flow to [competitor A] and [competitor B]
Claude: [Researches competitor onboarding approaches]
Claude: [Generates brief with feature comparison, strengths/weaknesses, and strategic implications]
```

In that example the user names an onboarding flow and two competitors. Claude then researches how those competitors approach onboarding and produces a brief with three parts: a feature comparison, strengths and weaknesses, and strategic implications.